The data embed inside a hillclimb `report.html` is not an exact copy of `state.json` in Claude Platform's eval tooling. It differs in two respects. First, strings of 1 KB or more that repeat across transcripts are stored once in `strtab`, a map that exists only in the embed. Second, tool payloads larger than 24 KB are clipped, with a pointer to the trace file left in the embed.